The Minutes Calculation for Billing guide in the partner-built Zoom plugin for Claude (anthropics/knowledge-work-plugins) gives four cost-optimization practices for Zoom SDK usage. Developers should monitor daily usage and set up alerts for unusual spikes. They should track by use case to identify which features consume the most minutes. They should optimize session duration by encouraging efficient meetings. Finally, they should review participant patterns to identify inactive participants.